**How to check whether prompt caching pays off on Claude Opus 5**

Prompt caching charges a premium to write a prompt into a cache and a reduced rate to read it again. Four checks show whether it suits a workload.

**Step 1: measure the prompt.** Claude Opus 5 cannot cache a prompt shorter than 512 tokens, so a 300-token instruction fails at this step. A large manual passes easily; the model's 1M-token context window holds roughly 555k words, or 2.5M Unicode characters, on the current tokenizer, and it takes text and images as input while producing text only.

**Step 2: price the write.** Base input is $5 per million tokens (MTok). A 5-minute cache write is $6.25 / MTok, a premium of $1.25. A 1-hour cache write is $10 / MTok, a premium of $5.

**Step 3: price the read.** A cache read on Claude Opus 5 is $0.50 / MTok, or 10% of base input, which saves $4.50 / MTok each time.

**Step 4: compare.** For a 200,000-token manual:

| Uses | Uncached | 5m write + reads | 1h write + reads |
| :-- | :-- | :-- | :-- |
| 1 | $1.00 | $1.25 | $2.00 |
| 2 | $2.00 | $1.35 | $2.10 |
| 3 | $3.00 | $1.45 | $2.20 |

One read repays the 5-minute write, and two reads repay the 1-hour write.

Repeat the calculation for any other model, because the read rate varies. It is 2.5% of base input on Claude Fable 5.2, Mythos 5.2, Fable 5.1 and Mythos 5.1, and 5% on Claude Opus 5.6, Opus 5.5, Sonnet 5.6 and Sonnet 5.5.